**Reply to a finance partner who ranked Claude models by token price**

Thank you for the spreadsheet. I can't use its ranking to choose a model for our Claude API workload, and here is why.

Your columns show price per token, while we pay per completed task, and the first does not predict the second. Two Anthropic results on one coding subset show this. A model with twice the token prices of the tier below, run at `low` effort (a setting that trades intelligence for cost), matched that lower model at its default effort for about 7% more per solved task. Meanwhile the model one tier below Claude Fable 5.1 matched Claude Fable 5.1 for a fraction of the cost, since both largely saturate the subset. We need to price each candidate on our own traffic, including the larger model at reduced effort.

The sample matters too. I plan to compare on our hardest tenth of tasks, because typical tasks flatter the cheapest model and its failures decide the bill. In one research run of 20 problems, two accounted for 43% of spend.

One candidate is missing from your list. We run a model a generation behind the current one in its tier, so upgrading, perhaps at lower effort, could be our cheapest move, and I will test it before any step-down. I won't promise a saving. Claude Fable 5.2 at default effort cost more per solved task than Claude Fable 5.1 on a coding benchmark, and on one research benchmark it cost less per task with a lower score. Please also allow engineering time, because an upgrade is a migration: breaking changes, a fresh prompt audit, and a new effort sweep from the new model's default.